**The base64 image content block in the Claude Messages API**

An `image` content block carries a picture to Claude inside a `user` message. In the Claude Cookbook vision notebook (published May 8, 2024), the block has `"type": "image"` and a `source` object with three fields: `"type": "base64"`, a `media_type` such as `"image/png"`, and `data`, which holds the base64-encoded file as a string. The notebook places it in the message's `content` list ahead of a `text` block that asks the question. In Python:

```python
import base64

def get_base64_encoded_image(image_path):
    with open(image_path, "rb") as image_file:
        binary_data = image_file.read()
        base_64_encoded_data = base64.b64encode(binary_data)
        base64_string = base_64_encoded_data.decode("utf-8")
        return base64_string

message_list = [
    {
        "role": "user",
        "content": [
            {
                "type": "image",
                "source": {
                    "type": "base64",
                    "media_type": "image/png",
                    "data": get_base64_encoded_image("140.png"),
                },
            },
            {"type": "text", "text": "What speed am I going?"},
        ],
    }
]
```